Local development on a copy of the TRES Finance plugin uses Claude Code's `--plugin-dir` flag:

```bash
claude --plugin-dir ./tres-finance-plugin
```

A regular install goes through the Claude Code plugin system instead, by adding the marketplace `tres-finance/tres-finance-plugin`:

```bash
/plugin marketplace add tres-finance/tres-finance-plugin
```

Either route loads the MIT-licensed TRES Finance plugin.